Four dropdowns on Google Cloud's key form are unfamiliar to the developer of a museum audio-guide script writer built on Claude. He wants to produce a key that Anthropic can encrypt and decrypt with, and he would rather not guess.

He is configuring customer-managed encryption keys (CMEK) with Google Cloud KMS, where his organization creates the key and Anthropic receives access. On the Key management page of the Google Cloud console, he opens an existing key ring or creates one in a location such as `us-east5`. After clicking **Create key** and entering a name, he selects:

* **Protection level:** HSM
* **Key material:** Generated key
* **Purpose:** Symmetric encrypt/decrypt
* **Algorithm:** Google symmetric key

Before clicking **Create**, he opens **Additional settings** and adds the label `anthropic-org-<ORGANIZATION_UUID>` with the value `true`, using his Anthropic organization ID in lowercase.